**Q: I'm just starting with Zoom Phone alerts. If my integration creates alert settings, shows them in a list, opens one, and removes old ones, what permissions map to each step?**

Zoom expresses those permissions as granular OAuth scopes, and the Zoom plugin in Anthropic's knowledge-work-plugins repository lists them in its granular-scopes reference:

- Add an alert setting: `phone:write:alert_setting`
- List alert settings with paging query: `phone:read:list_alert_settings`
- Get alert setting details: `phone:read:alert_setting`
- Delete an alert setting: `phone:delete:alert_setting`

Those are the stems. Each is listed with an `:admin` or `:master` suffix, so the full strings look like `phone:write:alert_setting:admin` or `phone:read:list_alert_settings:master`. The list scope uses the plural `alert_settings`, while the other three use the singular.